# Troubleshooting: internal plugins are never suggested in Claude Code

**Symptom.** Your marketplace's plugins have `relevance` declarations, yet Claude Code does not mention them in spinner tips or pin them at the top of the `/plugin` **Discover** tab. Tips for Anthropic's plugins may still appear, which proves nothing about your setup, since those built-in tips can show with any value of `pluginSuggestionMarketplaces`.

**Check 1: the key is set.** `pluginSuggestionMarketplaces` is unset by default, and then no marketplace-declared suggestion surfaces. It takes an array of marketplace names:

```json
{
  "pluginSuggestionMarketplaces": ["acme-corp-plugins"]
}
```

**Check 2: it is in managed settings.** The key's scope is managed only, so put it in the settings your organization deploys, such as `managed-settings.json`, not in a user or project file.

**Check 3: the marketplace is registered on the machine.** A listed name has no effect until it is. An entry in `strictKnownMarketplaces` (alias `allowedMarketplaces`) does not satisfy this check, because that allowlist only controls what users may add and registers nothing. Combine it with `extraKnownMarketplaces` to restrict and pre-register marketplaces in one file.

**Check 4: the source is declared in the same managed settings.** Claude Code also requires that the managed settings state where the marketplace is registered from. Either of two places works: the `extraKnownMarketplaces` entry for that name, or `strictKnownMarketplaces`. You can skip this declaration for the official marketplace.

Checks 3 and 4 must both pass for a name in the list to take effect.